To see how much of the Claude API an account has used, the place to look is the Claude Console, which offers usage tracking. That usage matters because Anthropic bills for what was actually consumed each month. US dollars are the currency for every payment, and the payment options for the Claude API include credit cards as well as invoicing.